**Q: I cover both huge tech names and small SaaS companies. I assume the comps-analysis skill in anthropics/financial-services doesn't force one metric set on both. Correct?**

A: Correct. The skill tells Claude to adapt a comparable company analysis to its specifics, and it gives that very contrast as an example: big tech mega-caps need different metrics than emerging SaaS startups. Sector-specific metrics should be added early, such as cloud ARR, enterprise customers or developer ecosystem for tech. Familiarity matters as well, since well-known companies may need less background and more focus on delta analysis. The last factor it names is decision type, because M&A requires a different emphasis than ongoing portfolio monitoring.